Rather than answering a separate question for every item on an international expansion tracker, the user gets one prompt asking which items have moved since the last session and describes all the changes in reply. A sample answer offered in that prompt is "outside counsel engaged — call scheduled for Thursday". The same reply may add items or alter due dates. Claude follows this single-prompt approach under the `expansion-update` skill, part of the employment-legal plugin in Anthropic's claude-for-legal GitHub repository.